**Where focus view went in April 2026**

Toggling focus view in Claude Code became a separate action from changing transcript verbosity in version 2.1.110 (April 15, 2026). Users turned focus view on or off with the newly added `/focus` command. Moving back and forth between the normal and verbose transcript remained on the keyboard, and that became the only thing the `Ctrl+O` shortcut toggled.